Training a new associate, a research director named Helen wants to show the order in which a forecast gets refreshed once fresh data arrives. The associate keeps jumping to the price target before entering the reported figures.

Helen can point to the `model-update` skill in Anthropic's `anthropics/financial-services` repository, which sets out a workflow of six steps for updating a financial model:

1. Identify What Changed
2. Plug New Data
3. Revise Forward Estimates
4. Valuation Impact
5. Summary & Action
6. Output

Valuation comes fourth, and it is recalculated with the estimates revised in the third step. Those revisions in turn rest on the new data entered in the second. An associate who follows the skill's sequence therefore reaches the price target only after the data is plugged in and the forecasts are revised.